**`response.response` in LlamaIndex ReActAgent queries**

`response.response` holds the final answer text of a query to a LlamaIndex `ReActAgent`, an agent that reasons and calls tools. Here `response` is the object returned by `agent.chat()`. The Claude Cookbook ReAct agent tutorial (published March 2, 2024, in Python, with Claude Opus 5.5 as the LLM) reads this attribute after each query and renders it in the notebook as an HTML paragraph with a 20px font.

```python
from IPython.display import HTML, display

response = agent.chat("What was Lyft's revenue growth in 2021?")
display(HTML(f'<p style="font-size:20px">{response.response}</p>'))
```